# Decision Guide: Pre-Review or Formal Review for an MCP Proposal?

A SEP is a proposal to change the Model Context Protocol or its processes. SEP-3398 (accepted 2026-10-14) gives sponsors two kinds of review by the Core Maintainers (CMs), and the state of the proposal decides which one fits.

**Is the direction still uncertain?** Ask for a pre-review. It exists so that direction, dependencies, and major concerns can be discussed before the work of a complete proposal is done. The request comes from a Working Group lead or a designated CM, and the step can be skipped entirely.

**Is there no SEP number or group approval yet?** Pre-review remains available. Its entry in the SEP review queue may link to an initial proposal without an upstream SEP number, and the sponsoring group's approval does not have to be complete.

**Is an acceptance decision needed?** Only formal review can produce one. Feedback from a pre-review is guidance, and it neither accepts the SEP nor reserves space in a release. A formal review entry links to the canonical upstream SEP PR, the pull request in the main MCP repository, and the SEP needs sponsorship from a Working Group or the Core Maintainer group first.

**Does timing matter?** When release managers set an agenda, ready formal reviews take priority over pre-reviews. Both kinds of scheduled review happen inside the CM review window, from six months to 2.5 months before a release, although queue submissions are possible all year.

**Does the proposal amend MCP governance?** Then a higher bar applies. Such a proposal must satisfy the stricter proposal, comment-period, and approval requirements of SEP-2085. SEP-3398 also leaves the existing authority of Lead Maintainers in effect.